# Code review: parsing a Get Bundle Plugins response in Python

This function handles the decoded JSON body from Get Bundle Plugins, the Claude API's beta organization endpoint that lists the Plugins in a Claude Tag Bundle (`GET /v1/organizations/claude_tag/bundles/{bundle_id}/plugins`).

```python
def plugin_list(status, body):
    if status == 403:
        raise RuntimeError("forbidden")
    ids = sorted(p for p in body["plugin_ids"] if p.startswith("plugin_"))
    if not ids:
        raise RuntimeError("bad response")
    return ids
```

**The prefix filter drops real entries.** Identifiers in `plugin_ids` start with `plugin_`, with one exception: an entry added in claude.ai can have another form. The filter would silently hide such a Plugin.

**Sorting discards information.** The array arrives in the order the Bundle holds its Plugins, and `sorted` replaces that with alphabetical order.

**An empty list is valid.** When a Bundle holds no Plugins, `plugin_ids` is empty. That should not raise an exception.

**The 403 branch loses the cause.** This endpoint's specific codes, such as `api_key_scope_missing`, are found at `error.details.error_code` in the response body. General HTTP errors are possible too, so read that field defensively.

**Check the shape instead.** A success is a `BetaClaudeTagBundlePlugins` object with `type` (always `"bundle_plugins"`), `bundle_id` (a string starting with `capp_`) and `plugin_ids` (an array of strings).

```python
def plugin_list(status, body):
    if status != 200:
        details = body.get("error", {}).get("details") or {}
        raise RuntimeError(f"{status}: {details.get('error_code')}")
    if body["type"] != "bundle_plugins":
        raise RuntimeError("unexpected object type")
    return body["plugin_ids"]
```